**My Claude requests use images, web search and extended thinking. I figured batches were for plain text prompts only. Do I have to strip all that out?**

Keep it all. Almost any Messages API request can go into a batch on Claude's Message Batches API, including:

- Vision
- Tool use, with all server tools: web search, web fetch, code execution, MCP connectors, advisor and tool search
- System messages
- Multi-turn conversations
- Extended thinking
- Resumable Messages (beta), for continuing a long response in a later request
- Most beta features

The exceptions are a small set of parameters, `stream: true` and `speed` among them, which return a validation error in batch requests.